**Drafts that match your voice and show where to review**

A hiring manager reviewing a role spec from Claude Cowork wants it to follow a familiar structure and voice, and wants to know which parts deserve attention first. The match in structure and voice comes from placing a well-liked example in the working folder that Cowork is pointed at. The review guidance comes from one extra line in the prompt: "flag anything you're not confident about."